**What are the rules for an async call's first running result when I've omitted the Claude response that came after it?**

The first running result, the initial `running` block for the call, is then still in your last `user` message, and a message holds only one result per call on the Claude API. What you do depends on the new result.

If it's final, replace the block with the new result alone, and keep what identifies the work, such as the job ID.

If it's another running result, leave the block unchanged and don't send the new output yet. Keep waiting and put that output in the call's final result. To deliver it sooner, send the request again, then send the output as a late result after Claude's response.